**What decides how far `acme-labs/*` extends in a Claude Tag Bundle? Is it literally every repo in the org?**

It extends as far as Claude's GitHub App does. Claude gets to a Bundle's repositories through that App, installed in a connected GitHub organization, and the installation determines which repositories the App reaches.

An entry of the form `owner/*` is measured against that reach. `acme-labs/*` covers every repository that the App reaches in the `acme-labs` organization, so the scope is the App's reach and not necessarily the whole organization. The entry also covers repositories that the App reaches later, with no edit to the Bundle. You can read a Bundle's entries through the Claude Tag API, a beta for Claude Enterprise organizations only.